Only five analytical chemists at Rafael's 200-person coatings company need research tools in Claude. He is an Owner on the company's Enterprise plan, and halfway through enabling the tools he gets a prompt to switch on another setting. He is tempted to click through.

Rafael is setting up Claude Science, the beta feature that adds scientific research tools to Claude, from **Organization settings > Claude Science**. On Team and Enterprise plans, set-up may ask the Owner to turn on a setting called **Chat and Cowork unified**. Before agreeing, the Owner should check who gets it, because that can be the whole organization, in this case far more people than five chemists.

So Rafael checks who would receive **Chat and Cowork unified** first, then decides. After set-up is finished, members go to claude.ai/science and select **Turn on Claude Science**, unless an Owner installed it for them.